**A Claude Code feature on every plan except Enterprise**

Four of the five Claude subscription plans, namely Team, Ultra, Max, and Pro, include a Claude Code feature that Enterprise lacks: voice calls. The feature covers three surfaces, which are mobile cloud sessions, claude.ai/code, and Desktop. A person signed in with a claude.ai account on Enterprise won't have voice calls on any of the three.